An engineer can alter the outcome of a Claude Code release gate, even turning it into an allow for a production release, without editing the gate or disabling it. Changing the environment of their own session is enough, because the gate is a hook script and hook scripts inherit the environment of whichever session launches them. Teams that use hooks as approval gates should count this inherited session environment among the gate's limits.